For a wedding seating-chart service, a developer is writing a thin HTTP wrapper by hand. One Claude agent will pass guest groups to helper agents that work in parallel. She wonders whether picking the newest model lets her drop the opt-in for experimental features from her requests.

It does not. The feature she is using is multiagent orchestration in Claude Managed Agents, which lets one agent coordinate with others inside a single session, and it is in beta on every model. An agent on `claude-opus-5-6` is in the same position as one on `claude-sonnet-4-6`.

Beta headers give access to experimental features and new model capabilities before they join the standard API. The one required here is:

```text
managed-agents-2026-04-01
```

Her wrapper should send that beta header on its multiagent requests whichever model the seating agent runs.